The context window has to hold Claude's thinking too, because thinking counts against it. Earlier thinking blocks, the response blocks for Claude's reasoning on previous turns, stay in a Messages API conversation and count as input. Which of those earlier blocks are kept is not uniform: it depends on the Claude model. A feature named thinking block clearing frees the space they take.